An agent on a self-hosted Claude Managed Agents server can't fetch just any web address, because its fetching tool accepts URLs only from certain sources. To get a refused page read, have your client put the address in a user message. Pages that redirect to another site can keep failing, and for those the client should send the destination URL. The tool in question is `web_fetch`, and the error that calls for the user-message fix is `url_not_in_prior_context`.